Ines, an in-house lawyer at an energy company, is unsure whether her duty to keep documents in a new dispute comes from the court's rules, a regulator or a contract clause, and she does not want to guess.

Research comes before issuance in the `legal-hold` skill of the `litigation-legal` plugin, in Anthropic's anthropics/claude-for-legal repository. Before a legal hold is issued, the skill tells Claude to identify the jurisdiction and where the preservation duty comes from: common law, a rule of civil procedure, a regulatory obligation or a contract. Claude is then to confirm three currently operative standards: the trigger (when the duty attaches), the scope (what must be preserved) and the sanctions exposure (the forum's spoliation doctrine). It is to cite primary sources and flag the forum relied on, since federal and state law can differ materially. If uncertain, it is to say so and get outside-counsel sign-off before issuing.